Information on the organization as a whole, as opposed to its members, workspaces or keys, has its own endpoint in the Claude Admin API. With curl the request needs an `anthropic-version` header and goes to `GET /v1/organizations/me`. Python code writes `client.beta.organization.retrieve()`. At the `ant` command line there is no colon sub-resource like `:users`, so the command is `ant beta:organization retrieve`.

```bash
curl https://api.anthropic.com/v1/organizations/me \
  -H "x-api-key: $ANTHROPIC_API_KEY" \
  -H "anthropic-version: 2026-10-21"
```